**Valid geography combinations for coordinator and members**

All `"us"`, all `"global"`, or no pins anywhere: these are the permitted combinations for a coordinator and its roster of member agents in Claude Managed Agents. Mixing `"us"` with `"global"`, or pinned agents with unpinned ones, breaks the rule that multiagent rosters be geo-uniform. The value being compared is `inference_geo` in each agent's `model` object.